A quality assurance manager at a large company has one objection to letting an AI reviewer choose its own path: a change touching forty files might get only some of them looked at. He asks how full coverage can be promised.

Greptile, whose code review agent investigates autonomously, answers this with hooks, a Claude Agent SDK feature that it uses to inject determinism where it matters. Determinism here means that a given step happens every time. In Greptile's code review, the hooks ensure that every file in a pull request, the proposed code change, gets examined. The agent still decides what to investigate next, while file coverage is guaranteed. Anthropic's case study describes that guarantee as essential for enterprise customers who need thorough, consistent coverage.